To start a trademark triage in Anthropic's `ip-legal` plugin (from the anthropics/claude-for-legal repository), a user does not need every detail ready. Entering the command with no argument prompts the skill to ask for the mark, the goods, the classes and the jurisdictions:

```
/ip-legal:clearance
```

Someone who already has the details can put the mark, goods or services and jurisdictions in quotes after the same `/ip-legal:clearance` command:

```
/ip-legal:clearance "APEXLEAF for an outdoor apparel line, planned launch US + EU"
```